Extended thinking in the Anthropic Python SDK is one extra argument, `thinking`, on a Messages API call. The example gives Claude Haiku 4.5 a 10,000-token thinking budget inside a 16,000-token limit, then reads each content block according to its type. The mode is deprecated, and Claude 4.7 and later models reject it.

```python
import anthropic

client = anthropic.Anthropic()
prompt = "Is 1,001 a prime number?"

response = client.messages.create(
    model="claude-haiku-4-5",
    max_tokens=16000,
    thinking={"type": "enabled", "budget_tokens": 10000},
    messages=[{"role": "user", "content": prompt}],
)

for block in response.content:
    match block.type:
        case "thinking":
            print(f"Thinking: {block.thinking}\n")
        case "text":
            print(f"Answer: {block.text}")
```